Tom manages a hotel's events calendar. He asks Claude to check the ticketing website where he is signed in, and Claude Desktop on third-party (3P) stops to ask whether Claude may use the site. He visits it daily and wants to know which answer to pick.

The question is a site approval in the built-in browser, the **Browser** pane in tasks and Code sessions. It appears in any permission mode other than **Auto mode** and bypass permissions mode. In his task, **Allow once** covers that page. **Always allow** saves the site on the device until he revokes it in **Settings**, which suits a site he uses every day.

Approval reaches further than public pages. Once Tom approves the site, Claude can read and interact with its pages as he sees them, including the pages behind his sign-in on that site.